**Design note: how the Agent Proxy egress check probes a runner**

`egress-check.sh` tests the egress rule, the network restriction on self-hosted Claude Code runners that use the self-hosted Agent Proxy (public beta). It runs on a throwaway runner, from an operator's own shell, as the runner's user and outside any session. Its job is to show that the proxy answers while DNS, outside hosts, cloud metadata and similar paths stay blocked.

*An unprivileged ping.* A copied `ping` binary has no file capabilities, so it can start without privileges. The script therefore makes a copy in a temporary folder under `TMPDIR`, which it sets to `/tmp`. When the copy can't run there, the script exits with status 2 and asks for a `TMPDIR` where it can.

*An extendable credential list.* Port 80 must be blocked on `169.254.169.254`, `169.254.170.2`, `169.254.170.23`, `fd00:ec2::254`, `fd00:ec2::23` and `fd20:ce::254`. Operators add any other credential address their cloud uses.

*Kernel settings on a plain VM.* A runner directly on a VM sets `NODE=none`, and the script inspects kernel settings instead of node addresses. The `smc` and `rxrpc` modules must be off through `install /bin/false`. `/proc/sys/net/mptcp/enabled` must be missing or `0`, which means Multipath TCP is off. The file `/etc/request-key.d/dns_resolver.conf` must contain `create dns_resolver * * /bin/false` as a whole line.

*Certificate verification.* Passing the proxy check takes a trusted certificate. The script picks `-verify_hostname` for a host name or `-verify_ip` for an IP address:

```bash
case "$PROXY_HOST" in *[!0-9.]*) verify=-verify_hostname ;; *) verify=-verify_ip ;; esac
if timeout 10 openssl s_client -connect "$PROXY_HOST:$PROXY_PORT" "$verify" "$PROXY_HOST" \
  -verify_return_error -brief </dev/null >/dev/null 2>&1
then result PASS 'proxy answers with a trusted certificate'; else result FAIL 'proxy check failed'; fi
```

Here `result` prints the line and marks the run as failed on `FAIL`.